The Claude apps from Anthropic come in web, desktop and mobile versions, and every plan type includes them: Free, Pro, Max, Ultra, Team and Enterprise. Four kinds of data sync across all of a user's devices, namely conversations, projects, memory and preferences. The condition for syncing is that the user is signed in.